It is the week after month end, and Tomás, a finance analyst at a software company, has three things to bring to a review meeting: how spending compares with the plan, what caused the gaps, and how two alternative plans for next quarter differ.

Those three jobs match the uses that Abacum names for its plugin in the Claude marketplace. With the Abacum plugin, a user can ask Claude to track performance against budget, see the variance behind what moved, and compare scenarios. Variance here means the difference between figures, such as actual results and the budget. Abacum's listing says all of this happens "on the same numbers your team plans on," so Tomás would be working from the Abacum figures his colleagues already use for planning.